Account research, call prep and outreach can be tailored to a seller's specific product and value proposition only when the seller's company is understood. That understanding has three parts: what the company sells, who its ideal customers are (the ideal customer profile, or ICP), and how it is positioned against competitors. The Common Room plugin, found under partner-built in Anthropic's knowledge-work-plugins repository on GitHub, says some of its skills give better output with this background, and it describes how to collect it in a reference file named my-company-context.md.